Every Friday, an engineering manager named Dana asks her team in chat who used Claude Code that week and tallies the answers by hand. The Claude API can tell her directly. In the Claude Code Usage Report (`GET /v1/organizations/usage_report/claude_code`, response type `BetaClaudeCodeUsageReport`), each daily record has an `actor` object naming who performed the actions. A person is identified by email address:

```json
"actor": {
  "email_address": "user@example.com",
  "type": "user_actor"
}
```

For a human user, `type` is always `"user_actor"`, so Dana can match `email_address` against her team roster. Her script should check `type` first, because an actor can also be an API key. Those records have `type` set to `"api_actor"` and carry `api_key_name` rather than an email address. Each request covers a single UTC day, so a week's tally needs one `starting_at` date per day.